A new marketing hire, Chloe, hears teammates say that Claude can work with their Slack and Notion accounts. She has looked through her computer for something to install and found nothing, and she wants to know where people find these links and what else is on offer.

Slack and Notion are cloud services, so they connect through remote connectors, which link Claude to tools over the web. There are two places to browse and add remote connectors: the connectors page and the Connectors Directory. Chloe goes to either one, finds the tool she wants and adds it. From then on it is available on web, mobile, Cowork, Claude Desktop and Claude Code without extra setup.

Desktop extensions, meant for tools running on her own computer, are installed elsewhere, in the Settings of the Claude Desktop app.